`installation_settings` and `shares` are the two Plugins API paths that a Claude Enterprise organization reads to learn who has access to a plugin. `GET /v1/organizations/plugins/{plugin_id}/installation_settings` shows who can use a plugin that the organization owns. `GET /v1/organizations/plugins/{plugin_id}/shares` shows who a member has shared their own plugin with. The shares resource is read-only, so the API can report a member's shares but has no call to modify them.